`egressProxyPacUrl` in Claude Desktop on 3P names a proxy auto-config (PAC) file, and that file's answer for the inference endpoint matters. It should return an HTTP proxy entry:

```
PROXY host:port
```

An answer of `DIRECT`, or one containing only `SOCKS`, means no proxy. If `DIRECT` is listed after a proxy and that proxy is down, new Code sessions skip the proxy fully until it is back.